Sazabi connects to 80+ log sources, according to its Claude marketplace listing. The listing names six of them: Vercel, AWS, GCP, Cloudflare, Supabase and OpenTelemetry. Sazabi is an AI-native observability and security platform that ingests logs and traces from across a user's stack, and its connector lets Claude work directly with that production data.